**`platform_telemetry_destination_created` and `endpoint_url`**

`platform_telemetry_destination_created` records that a telemetry destination was registered for the organization. Anthropic's Compliance API returns it from `GET /v1/compliance/activities`. Its optional `endpoint_url` field contains the scheme, host and port of the destination's endpoint URL, with no path. Older events are an exception, since they can carry the whole URL as stored.

```json
{
  "type": "platform_telemetry_destination_created",
  "telemetry_destination_id": "tdst_01HX...",
  "endpoint_url": "https://collector.example.com"
}
```